**Nowhere to choose a bucket for Safety Cases**

An admin opens a workspace's Data retention page on Claude Platform, intending to send Transcripts and Safety Cases to the company's own bucket, and finds no setting for it. The first thing to confirm is that the **Enterprise Frontier Safeguards** card is the selected one. When it is and the option is still absent, the next step is to reach out to the Anthropic account team. The missing setting is called **Safety Case and Transcript storage**, and it's part of Enterprise Frontier Safeguards (EFS), which is a beta feature.